**`claude_code.managed_settings` (Anthropic Python SDK, beta)**

`client.beta.organization.claude_code.managed_settings` is the beta namespace for an organization's Claude Code managed settings. It contains three sub-resources: `configuration`, `rbac_groups` and `rbac_group_default`, where RBAC stands for role-based access control. Every endpoint behind them begins with /v1/organizations/claude_code/managed_settings/, followed by the name of the sub-resource.

```python
client.beta.organization.claude_code.managed_settings.configuration
client.beta.organization.claude_code.managed_settings.rbac_groups
client.beta.organization.claude_code.managed_settings.rbac_group_default
```